**`linked_organization_billing_unavailable`: who pays for a cut reply**

`linked_organization_billing_unavailable` can end a Claude API reply after it has started, in Claude Platform linked billing (beta), where requests are billed to a customer's Claude organization. No one pays for the reply that was cut. A step that the request had already finished is treated differently: the customer pays for it. Claude's turn before a web search is an example of such a step.